An event identifier like `whe_9d5c1f7e...` shows up in two places when Claude Managed Agents delivers a webhook to an HTTPS endpoint. One copy travels among the request headers, as `webhook-id`, alongside `webhook-timestamp` and `webhook-signature`. The other is in the JSON body, at the outermost level of the envelope next to `type`, `created_at` and `data`. Both hold an identical value, and the body field is named `id`.